# Briefing: how the skill guards against the author's own knowledge

The verification design in `k12-check-for-understanding`, a math formative-check skill in Anthropic's `anthropics/k12-teacher-skills` repository, starts from one problem. Whoever wrote an item knows which answer was intended, and to that author a keyed item with two correct answers looks fine. The skill gives Claude several practices to work against this.

**Check finished files.** The skill's two checks, Gate A and Gate B, run on the student handout and teacher guide once they exist in `$OUTPUT_DIR`. They are not run during composition. Claude reads each item back as text and works from what is on the page.

**Borrow a fresh reader.** When a subagent is available, it receives only the student handout. The key, the guide and all context are withheld. It answers each item and reports every choice it can defend. The skill's reasoning is that a fresh reader "cannot rationalize toward the answer you meant."

**Type out the argument.** In Gate A, which tests for a single defensible answer, Claude writes the strongest case for each choice into `/tmp/verify_notes.md`. In the skill's words, "a case you have to type out is one you have to actually make."

**Write down the numbers.** Gate B tests whether a student's error leads to the wrong choice built for it. The skill's worked failure has totals of 45, 70, 95 and 120, with first differences of 25, 25 and 25. A wrong choice saying "the total paid does not increase by the same amount every time" is false about that table, so a student applying the additive test goes elsewhere. Recording the differences exposes the fault, while reading the choice and nodding does not.